`organization_id` is typed as an optional query parameter on Get Plugin Version, the Plugins API endpoint that retrieves one version of a Plugin for Claude Enterprise organizations. One kind of key cannot skip it: a key that has no organization of its own must always pass `organization_id`. The parameter takes the organization's UUID or its `org_`-prefixed ID.

```
GET /v1/organizations/plugins/{plugin_id}/versions/{version}?organization_id={organization_id}
```